# Meeting minutes: standardizing refusal fallbacks for Claude Fable 5.2 services

**Item 1: whether to opt in.** The group reviewed how `claude-fable-5-2` behaves on the Claude Messages API when its safety classifiers decline a request. With no extra configuration, the request ends there, since fallbacks are opt-in. Adding the `fallbacks` parameter and its beta header makes the API repeat a request declined on policy grounds on the fallback model, without a second call from the client. Opting in by default is the recommended practice. *Agreed: new services include it from the start.*

**Item 2: which beta header.** Two values of `anthropic-beta` are valid. The array form, such as `"fallbacks": [{"model": "claude-opus-4-8"}]`, works with `server-side-fallback-2026-06-01` and with `server-side-fallback-2026-07-01`. The scalar form, `"fallbacks": "default"`, requires the July value. One engineer proposed building the date from a configuration variable, and the idea was dropped because any other `server-side-fallback-*` value produces a 400. *Agreed: hard-code `server-side-fallback-2026-07-01`, which supports both forms.*

**Item 3: the nightly batch job.** Server-side fallbacks cannot apply there, as the Batches API rejects the parameter. *Agreed: the shared request builder leaves `fallbacks` out of batch requests.*

**Item 4: cloud platforms.** The parameter is unavailable on Amazon Bedrock, Vertex AI and Microsoft Foundry. For Claude Platform on AWS, Anthropic's documentation does not list it, so the group will not assume support. *Agreed: deployments on these four platforms omit the parameter.*

**Action items.** Add the header and the `fallbacks` field to the curl template for direct Claude API calls. Give the request builder a platform flag that controls whether the field is included.